Between two client calls, a solo advisor has a minute to learn how a household's portfolio stands. The Executive Summary of the portfolio-rebalance-review skill, part of Anthropic's Claude for Financial Advisors plugin, is written for the advisor and runs three or four sentences. It says where the household stands against its reference, such as an investment policy statement or model portfolio, and names the one or two differences that matter most. Each difference is framed as within or outside that reference, never as good or bad, since the skill makes no suitability determination. If the household has a concentration figure with nothing to measure it against, the skill has the figure read "no stated reference on file". Claude is told never to call such a figure "typical" or "high".